**Steps 1 and 2 of the test-driven development example**

The test-driven development example in Anthropic's guide "Scaling agentic coding across your organization" opens with Step 1, "Define requirements with Claude Code". The requirements take the form of a request for tests, shown in the guide as this terminal command:

```bash
claude-code --task "Create comprehensive tests for a user authentication system with registration, login, password reset, and JWT token management"
```

Step 2, titled "Run tests (they should fail)", follows. Failure is the expected result at that stage because the implementation has not yet been written.